A ticket in the backlog of a PHP survey-analysis dashboard reads: "Try again automatically when Claude is briefly unreachable or too busy." The developer who picks it up is estimating how much code the work will take.

Possibly none, because the Anthropic PHP SDK already retries out of the box. Its default is up to two retries, which makes three attempts counting the first request. The failures it retries are:

- connection errors
- timeouts
- 408 Request Timeout
- 409 Conflict
- 429 Too Many Requests
- 5xx server errors

A plain `new Client()` behaves this way with no configuration. An extra loop written around the call would stack on top of these built-in attempts. If two retries is the wrong number for the dashboard, the `maxRetries` request option changes it.